**Who on our side has new work once we save Enterprise Frontier Safeguards? My manager assumes Anthropic handles the reviewing.**

Your manager's assumption stops holding for that workspace. On Claude Platform on AWS, saving Enterprise Frontier Safeguards (EFS, in beta) makes the Claude Console turn off Anthropic Human Review, in which a small, specialized team at Anthropic reviews prompts and responses. Under EFS that review is always off.

After the change takes effect, the Anthropic team no longer reviews the workspace's new prompts and responses, and reviewing Safety Cases falls to your team. Anthropic sends Safety Cases to the bucket you selected under **Safety Case and Transcript storage**, so decide who will read them before you save.